**HTTP client behavior for MCP Registry aggregators**

An MCP Registry aggregator, a downstream service that scrapes the registry (currently in preview), should use a client that negotiates and decodes HTTP compression. With curl, the option is `--compressed`:

```bash
curl --compressed "https://registry.modelcontextprotocol.io/v0.1/servers?limit=100"
```

It should persist results locally and avoid repeating a full crawl for each user request. When a request fails or is rate limited, the aggregator should retry with backoff rather than restart concurrent full downloads.